**Q: I've locked down plenty of desktop apps before. For Claude Desktop on 3P, which keys cover local Code sessions, WSL, the iOS Simulator and the like, and which are Admin Console compatible?**

Five Capabilities keys in Claude Desktop on 3P (third-party) are relevant, and they split into two groups.

These also work with the Admin Console:

- `disableDesktopLocalSessions`: Disable local Code sessions
- `iosSimulatorEnabled`: Allow the iOS Simulator
- `claudeCodeProcessWrapperEnabled`: Use Claude Code's corporate launcher

These have no Admin Console badge:

- `disableWslSessions`: Block WSL sessions
- `codeModeWithSandboxEnabled`: Allow Code Mode where the sandbox is required

The badge marks keys that also work with Admin Console deployments. Badged or not, a key can come from an MDM profile, the local configuration file or a bootstrap server unless its label says otherwise.